Leo runs a model railway club and wants members to see the signal box he designed with Claude. He assumes that a look-only link means nobody can end up with a printable file.

A Claude 3D Builds design (the feature is in beta on Pro, Max, and Ultra plans) is shared like any other artifact, by clicking "Share." Leo's assumption is only partly right. People who have view-only access or a public link can't export his design directly. However, a member who has 3D Builds may be able to duplicate the design, and can then change or export that copy. Leo should decide who gets the link knowing that a view-only share may still lead to an exported copy.